Permanently wiping agents, sessions and session files from self-hosted Claude Managed Agents on Docker Compose takes two steps in a fixed order: the database goes first, then the volumes that hold session files. Anyone who chose their own Compose project name must export `COMPOSE_PROJECT_NAME` and substitute that name after `project=`, or another stack's data can be deleted. Adding `-v` to the shutdown command handles the database, and `docker volume rm` handles the session volumes:

```bash
docker compose down --remove-orphans -v
docker volume rm $(docker volume ls -q --filter label=cma-server.project=cma-server)
```